No more than 100 workspaces can be listed in a Terraform configuration for an Anthropic OpenTelemetry destination. An organization that needs wider coverage than an `include` list allows has two other options. Choosing `all` covers every workspace, current and future, while `exclude` covers the same set minus the ones it names. Both reach every Region on Claude Platform on AWS.

```terraform
workspaces = { exclude = { workspace_ids = ["wrkspc_..."] } }
```

These three options belong to the `workspaces` argument of the Anthropic Terraform provider's `anthropic_beta_telemetry_destination` resource.